Facilities coordinator Ngozi wants a wall display of the company's Zoom conference rooms: all rooms, the most troubled ones, the problems reported and the details of any single room. Her developer counts five API calls and asks whether that means five permissions.

Three are enough, going by the granular scopes reference in the partner-built Zoom plugin from Anthropic's knowledge-work-plugins repository. That file maps Zoom endpoints to OAuth permission strings, and some Zoom Rooms dashboard endpoints share one:

- `dashboard:read:issues_zoomroom` covers Get issues of Zoom Rooms and Get top 25 issues of Zoom Rooms.
- `dashboard:read:list_zoomrooms` covers List Zoom Rooms and Get top 25 Zoom Rooms with issues.
- `dashboard:read:zoomroom` covers Get Zoom Rooms details.

All three take `:admin` or `:master`. Get top 25 Zoom Rooms with issues falls under the list scope, even though its name mentions issues.